Commands that the `bash` tool executes on a Mac run under Bash 3.2, the system shell, when the Mac hosts a self-hosted worker for Claude Managed Agents (beta). The cause is a fixed location: CLI and SDK workers alike invoke one exact path and skip any `PATH` lookup. Every worker host therefore has to be a Linux or macOS machine that provides `/bin/bash`.